A video-captioning company reaches Claude through Amazon Bedrock today and is considering Microsoft Foundry or Google Cloud next year. Its code tunes how many tokens Claude spends per response, and the platform lead wants to know whether that tuning survives a move.

The effort parameter is a stable feature on every platform under consideration. It is stable on:

- the Claude API
- Amazon Bedrock
- Amazon Bedrock (bedrock-runtime)
- Claude Platform on AWS
- Claude Models on Google Cloud (Anthropic managed)
- Claude Models on Google Cloud (Google managed)
- Microsoft Foundry

Both the Anthropic managed and the Google managed offerings on Google Cloud are covered, so either choice keeps effort available. Effort is also eligible for zero data retention (ZDR), with the exception that restrictions apply to Covered Models.